**Get Federation Issuer with curl**

The Claude API's Get Federation Issuer endpoint retrieves a registered external OIDC identity provider by ID. With `$FEDERATION_ISSUER_ID` set to an `fdis_...` value, the curl call is:

```bash
curl https://api.anthropic.com/v1/organizations/federation_issuers/$FEDERATION_ISSUER_ID \
    -H 'anthropic-version: 2026-10-21' \
    -H "Authorization: Bearer $ANTHROPIC_API_KEY"
```

Although the variable is named `ANTHROPIC_API_KEY`, the bearer credential must be an OAuth access token with the `org:admin` scope. Admin API keys are not accepted.